**Q: Help me understand the actual risk here. If I skip PKCE in my Zoom integration and someone grabs the authorization code, what's the worst they can do?**

They can end up with full access to the account, according to the PKCE (Proof Key for Code Exchange) guide in the Zoom plugin from Anthropic's knowledge-work-plugins repository. The guide lays out the attack in four steps. The attacker intercepts the authorization code, exchanges it using the `client_secret`, receives the `access_token` and `refresh_token`, and then has full account access. As for how the secret leaks, the guide notes that a client secret embedded in mobile or single-page app code can be found by anyone who decompiles or inspects the app.